Suppose a member attaches a PowerPoint deck to a claude.ai chat with code execution turned off, and the Compliance API shows no classification for it. That result is expected. The same holds for a Word file in that chat, for Word and PowerPoint files placed in a project on claude.ai, and for text supplied by Claude connectors. What these examples share is that Claude receives the content only as text. Some text-only content of this kind carries no Microsoft Purview sensitivity labels in the Compliance API, where labels are a Claude Enterprise beta.